**Q: I've used a few connectors before. Does Oak's have tools at the level of single lessons, and anything for misconceptions or vocabulary?**

It has both. The Oak National Academy connector for Claude includes four lesson tools: `get-lessons-assets`, `get-lessons-quiz`, `get-lessons-summary` and `get-lessons-transcript`. It also includes four keyword and graph tools: `get-keywords`, `get-keyword-graph`, `get-misconception-graph` and `get-prior-knowledge-graph`. Those last names echo content that Oak's marketplace listing says Claude can draw on, namely keywords, common misconceptions and prior knowledge requirements. Oak adds that Claude will not always draw on its content, even with the connector in place.